**Wanting a look before code leaves the laptop**

Kenji, a mobile team lead, lets Claude Code work unattended for long stretches. Near the end of each task he changes permission modes by hand so that he can see the work before it is pushed.

That manual switch is unnecessary. In auto mode, where a classifier model reviews actions instead of the user, Claude Code pushes to any branch of the working repository and creates a pull request matching the request without a prompt. The exceptions are pushes or pull requests on the classifier's blocked list, such as secrets or sensitive data leaving the repository, or a pull request that targets a different repository or organization.

To get a human checkpoint while staying in auto mode, Kenji adds `permissions.ask` rules for the push and pull request commands. These rules match the command as written, so his rules have to match the commands that Claude actually runs.